**Pinpoint cites in deposition-prep**

The deposition-prep skill in Anthropic's litigation-legal plugin requires that a pinpoint cite, a reference to a specific place in the record, support the whole proposition it is attached to. For an impeachment point that "the witness said X, Y, and Z on [date]," Claude verifies that the cite supports X and Y and Z. If it supports only Z, Claude either narrows the proposition or splits the cite, as in "said X (Tr. p. 10), Y (Tr. p. 12), Z (Tr. p. 15)". A partial cite, the skill says, is how a confrontation falls apart.